Anthropic's webinar page for "Claude for Work: Unlocking the power of Claude with research and the Google Workspace integration" makes a claim about what the two featured capabilities change. It tells viewers that they will see "how Claude transforms from a helpful assistant to a powerful collaborator that delivers insights in minutes." The wording is Anthropic's own characterization of Research and the Google Workspace integration.